After his team updated Claude Code, platform lead Dele noticed a new row in the panel below his prompt. A background worker had started without his asking, and it already knew the whole discussion. He wondered whether someone had changed a shared setting.

The defaults explain it. The worker is a fork, a subagent that inherits the entire conversation so far, and fork mode is what lets Claude start one on its own. Fork mode is on by default from Claude Code v2.1.302, and in an interactive terminal session it is on by default from v2.1.232. A terminal user can therefore see this behavior on an earlier version than colleagues who work in other kinds of session.

Dele has two ways to stop it. He can add `"Agent(fork)"` to `permissions.deny` in settings to block forks only, or set `CLAUDE_CODE_FORK_SUBAGENT` to `0` to turn fork mode off.